# How Claude Tag memory is scoped in Slack

Claude Tag is Claude working in a team's Slack channels, available on Team and Enterprise plans. It records memories as it works, and the channel where a memory was made determines where it is saved and who can draw on it later.

**Public channels** can add to the shared workspace memory. A note that Claude Tag saves there from one public channel is available when someone asks a question in a different channel. The sharing is intentional, so a team that doesn't want it should do that work in a private channel.

**Private channels** have a one-way relationship with the shared pool. Claude Tag reads the shared workspace memory there but writes only to the private channel's own store, so nothing learned in that channel leaks into the pool.

**Direct messages and other workspaces** stay separate in both cases.

Memory files are not transcripts. The two are separate records, and deleting a memory file leaves the transcripts in place. A channel's visibility setting is also not a way to relocate memory: switching a channel from public to private, or from private to public, doesn't move anything already saved. Deleting stored data happens at the workspace or channel level.

There are two ways to review what Claude Tag has kept:

| Who | How |
|---|---|
| An Owner | Opens **View memory files** from the ⋯ menu on a workspace's or channel's page, then reads, edits, or deletes the store |
| Anyone in the channel | Asks Claude Tag what it remembers and curates the memory from there |